`redacted` blocks are something a Claude Managed Agents (beta) client can receive but cannot submit. They stand in for the advice of an advisor model (a model that the primary thread consults mid-turn) whose policy hides its output from clients. If a client puts such a block in an event of its own, the API rejects that event with a 400. A related limit covers the advisor's thinking: it is never surfaced, and that holds for advisors that deliver plaintext advice as well as for those that deliver redacted advice.